The founder of an event-planning chatbot clicks **Open Claude Console** in the Google Cloud console, hurries through a Google permissions page, and is told that the connection failed and to try again.

His project uses Claude Models on Google Cloud (Anthropic managed), the Anthropic-run Claude API accessed through Google Cloud. When someone opens the Claude Console for this offering, Google might show a consent screen asking to allow it. A skipped checkbox on that screen produces this symptom. On the next attempt he does the following:

1. He picks the Google account that he uses in the Google Cloud console.
2. If Google displays the checkbox **See, create, edit, and delete your Anthropic-managed Claude Platform resources**, he selects it.
3. He clicks **Continue**.

When that checkbox is shown and left unselected, the Claude Console can't connect, and it asks for another try.